**How to manage a memory store with the Claude Memory Stores beta API**

A memory store is the top-level resource of the Claude Memory Stores beta API, and six endpoints act on stores directly. The steps below give the method and path for each task. The placeholder `{memory_store_id}` stands for the identifier of the store in question.

1. **Create a store.** Send `POST /v1/memory_stores`.
2. **See which stores exist.** Send `GET /v1/memory_stores` to list memory stores. The path matches the one used for creation, and only the method changes.
3. **Look at one store.** Add the identifier and send `GET /v1/memory_stores/{memory_store_id}` to retrieve it.
4. **Change a store.** Keep that path and switch the method: `POST /v1/memory_stores/{memory_store_id}` updates the store.
5. **Archive a store.** Send `POST /v1/memory_stores/{memory_store_id}/archive`.
6. **Delete a store.** Send `DELETE /v1/memory_stores/{memory_store_id}`. Deleting and archiving are separate operations with separate endpoints.

Three of these requests use POST, so the path needs care. POST on the bare base path creates a store, POST on a path ending in the store's identifier updates that store, and POST on a path ending in `/archive` archives it. The two GET requests split along the same line: without an identifier the call lists stores, and with one it retrieves a single store.